A request that tuned sampling on Claude Haiku 4.5 may fail with an error once it is pointed at Claude Haiku 5.5. The newer model introduces a breaking change under which sampling parameters can be rejected. The remedy is to leave them out of the Claude API request. Three parameters are affected, and none should be sent to Claude Haiku 5.5: `temperature`, `top_p`, and `top_k`.